Most calls from a board game rules referee succeed, but the ones from its "tournament" tier fail with a 400. The Go backend uses Claude Opus 5 and switches reasoning off everywhere with this Anthropic Go SDK value:

```go
Thinking: anthropic.ThinkingConfigParamUnion{OfDisabled: &anthropic.ThinkingConfigDisabledParam{}},
```

The only difference in the failing tier is that it sets `Effort` under `OutputConfig`, the cost-quality control, to `xhigh`.

That pairing is the cause. Claude Opus 5 accepts `OfDisabled` only when effort is `high` or lower; with `xhigh` or `max` it returns a 400. The tournament tier has two valid forms. It can keep thinking disabled and drop effort to `high` or below, or it can keep `xhigh` and leave `Thinking` unset, which runs adaptive thinking on Claude Opus 5.

Upgrading would tighten the rule: Claude Opus 5.5, Claude Opus 5.6 and Claude Sonnet 5.6 reject `OfDisabled` at every effort.